`/legal-builder-hub:skills-qa [skill]` evaluates a skill against the Legal Skill Design Framework before it is installed. The evaluation covers design, failure modes and trust surface, and includes a prompt-injection heuristic scan. A second command, `/legal-builder-hub:related-skills-surfacer`, suggests related community skills based on what the user has been doing, and it can be invoked directly or through a hook after a task. Both are part of the Legal Builder Hub plugin in Anthropic's `claude-for-legal` repository.